**Q: Each of our repos sets its proxy and CA certificate in its own Claude Code settings. Will auto mode on self-hosted runners keep using those?**

Not after auto mode's checks move to the server (update runners before February 16, 2027). Auto mode then can't use connection settings that come only from a repository's Claude Code settings. If you trust them, set them on the runner too, where they apply to every repository. Add proxy or certificate variables such as `HTTPS_PROXY` or `NODE_EXTRA_CA_CERTS` to the runner's environment variables. Amazon Bedrock or Google Cloud connection settings need setting on the runner as well.

Don't set a gateway address (`ANTHROPIC_BASE_URL`) on the runner, because the runner overwrites it. Self-hosted environments are in public beta on Team and Enterprise plans.